A recruiter sends an offer letter out for signing and realizes an hour later that the start date in it is wrong. He wants to look up the request he sent, withdraw it, and send a corrected letter.

The Lumin extension in the Claude marketplace has a tool for each of those steps, since it manages signature requests from start to finish. `get_signature_request_on_lumin_by_id` retrieves a request, `cancel_signature_request_on_lumin_by_id` cancels one, and `send_signature_request_on_lumin` sends one. As their names show, the retrieval and cancellation tools both identify the request by its ID, so the recruiter needs the ID of the faulty offer for those two steps. In his case the order is to retrieve the original request, cancel it, and then send a new request with the fixed letter.